`input_examples` is an optional property on Claude API tool definitions that supplies example input objects, showing Claude how to call the tool. It works on user-defined tools and on Anthropic-schema client tools, meaning tools whose schema Anthropic defines while your application handles execution. Three client tools are excluded: `computer_toolset_20260801`, `browser_toolset_20260801`, and the wait tool. Server tools, which run on Anthropic's infrastructure and include web search and code execution, don't support `input_examples` at all.